**One turn, one process, or one chat?**

Suppose a Playwright server keeps one browser instance per Model Context Protocol (MCP) session. Depending on the host, that browser could last for a single user turn, for an agent process, or for a long-lived chat, and the spec as of March 2026 did not settle the matter. The author choosing what to scope to the session was building on an abstraction whose meaning belonged to someone else. This argument against sessions is made in SEP-2567, created on 2026-03-11.